**Self-hosted environments and repository skills in Claude Code Projects**

A self-hosted environment changes what a cloud thread of a Claude Code project picks up from its repositories. In that environment, the thread doesn't load the skills, agents, or commands stored under `.claude/`. To make them available, add your skills, agents, and commands to the runner image. Projects, where Claude coordinates tasks as parallel threads, are in public beta on Pro, Max, Ultra, Team, and Enterprise plans.